A game developer's asset build takes about 40 minutes. Her logs show that the agent requested an hour for the shell command, yet the build did not get past ten minutes.

The cause is the foreground cap of the built-in `Bash` tool in the Claude Agent SDK for Python. For a foreground command, `timeout` is capped at 600000 ms by default, and higher values are clamped. With `run_in_background` set to true, on Claude Code v2.1.285 or later, `timeout` is instead the background time limit. That limit is 1800000 ms when `timeout` is omitted, and it is capped at 7200000 ms unless raised. A 40-minute build exceeds the 30-minute background default, so the tool call needs both fields.

```python
{
    "command": "make assets",
    "run_in_background": True,
    "timeout": 3600000,
}
```